Priya wants an autonomous agent to build her volunteer-scheduling app, but she has only a loose idea and no written plan to hand over. In the GitHub repository anthropics/riv2025-long-horizon-coding-agent-demo, the starting point is `prompts/BUILD_PLAN_TEMPLATE.md`. Claude reads this template when helping a user create a new project's `BUILD_PLAN.md`. Each part of the template explains what to fill in, and the template adds notes on compatibility with the repository's CI/CD pipeline, the automated workflows that deploy the app.

One caution applies before Priya relies on it. The repository was built for the AWS re:Invent 2025 demo and is archived and no longer maintained. Its code is provided as-is for reference, with no further updates, bug fixes or security patches, and its README calls it a starting point rather than a production-ready template.